Marisa runs people operations alone at a regional furniture maker. In one week she has to fill a role, welcome a new hire, prepare reviews and answer a question about pay, and she wants a single tool that covers all of it.

The human-resources (HR) plugin in Anthropic's knowledge-work-plugins GitHub repository fits that spread of work. It is a people operations plugin that helps with recruiting, onboarding, performance management, policy guidance and compensation analysis. It is designed primarily for Cowork, Anthropic's agentic desktop application, and it also works in Claude Code, so Marisa can use either one.

She does not have to connect any systems first. The plugin works standalone with the input she provides, and its README describes it as "supercharged" once an HR team connects its HRIS, ATS and other tools.